"The Console says Active, so we're fine" is how a developer on a warehouse inventory chatbot has been judging the health of the Amazon S3 bucket that Anthropic writes to. That signal isn't enough.

The bucket is customer-owned storage under Enterprise Frontier Safeguards (EFS), which is in beta on Claude Platform. An inconclusive daily check leaves the status unchanged even when the bucket has stopped working, so the status shouldn't be trusted alone. Waiting for a failure email isn't a safe method either.

The way to notice a failure is to send requests and watch whether new objects appear under `slab/` or `safeguards-data/slab/`.

One case needs patience. If the storage destination was selected for the workspace within the last few hours and both prefixes are still empty, the change might not have taken effect yet.